"How hard should the model work on each request?" wonders the sole engineer behind a farm irrigation dashboard. The product writes short daily notes about soil readings, and the same engineer also wants an agent to restructure the dashboard's tangled scheduling code.

On Claude Opus 5 the control for this is effort, which sets how much the model thinks. Its default is `high`, and that is the place to start. The `low` and `medium` levels give strong quality at a fraction of the tokens and latency of higher settings, which makes them candidates for the daily notes wherever quality holds. For demanding coding and agentic work, such as the scheduling rewrite, `xhigh` is the level to step up to.

The final choice comes from the engineer's own evals, meaning test cases from the real workload: run them at several levels and keep the one whose results justify its cost.